An internal dashboard for a shipping rate comparison agent treats `thinking_tokens` as the cost of everything inside `thinking` blocks. The analyst proposes using that number to judge how much the agent's status notes add on `claude-sonnet-5-5`.

That number leaves the notes out. On this model, longer notes between tool calls are progress updates, a beta feature. Although each arrives as a `thinking` block, its note is not part of `thinking_tokens`. It is counted in `usage.output_tokens`.

Measuring the visible text would also mislead. What the block shows is a summary, normally a sentence or two, whereas `usage.output_tokens` counts the note at its full length. The dashboard should track `usage.output_tokens` to capture what progress updates contribute, and it should not read `thinking_tokens` or the length of the displayed text as a measure of them.